**What `input_tokens` means under Claude prompt caching**

`input_tokens` in the Claude API usage response counts only the uncached tokens after the last cache breakpoint, the final position marked by `cache_control`. It does not represent all input. With a 200k-token document already cached and a 50-token user question, usage reports:

- `cache_read_input_tokens`: 200,000
- `cache_creation_input_tokens`: 0
- `input_tokens`: 50

The total is 200,050 tokens. This breakdown matters for understanding both costs and rate limit usage.